Plugins for a home-automation hub ship their tool definitions as JSON files, which a Go loader turns into entries for Claude API requests. The loader decodes each file and then attaches the raw bytes, as it does for whole requests, yet the request doesn't carry the file's original JSON.

A single tool entry is a union, a value with several possible variants, and the Anthropic Go SDK treats it differently. If `UnmarshalJSON` fills one of the variants, the SDK sends that variant instead of the raw JSON. For a value that is itself a union, such as one `ToolUnionParam` or one `MessageParam`, leave out `UnmarshalJSON` and call only `param.SetJSON` (SDK v1.20.0 or later):

```go
var tool anthropic.ToolUnionParam
param.SetJSON(b, &tool) // b holds the file's JSON
tools = append(tools, tool)
```

The two-call sequence still applies to a full `MessageNewParams`.